`AwsClientOptions` is where a different `ApiKey` goes for the C# `AnthropicAwsClient`: build a new client with the key set there. Setting `ApiKey` or `AuthToken` through `WithOptions` is ignored by cloud platform releases that depend on version 13 of the `Anthropic` package (Claude API version `2026-10-21`). The Bedrock, Bedrock Mantle, Foundry, Google Cloud and AWS clients and `AnthropicVertexClient` determine how to authenticate when they are built, and most of them use the `Authorization` header for it.